**Most of our tickets are people asking about the product, asking how to use it, or telling us what they think. How could I split those up for Claude to classify?**

Three example intent categories (labels for what the customer wants) match that mix:

* **Product information:** feature inquiries, product compatibility questions, pricing information and availability inquiries.
* **User guidance:** how-to questions, feature usage assistance, best practices advice and troubleshooting guidance.
* **Feedback:** bug reports, feature requests, general feedback or suggestions, and complaints.

Under this split, asking whether a feature exists is product information, asking for help using it is user guidance, and asking for it to be built is feedback. These are examples, so adapt them to your system, and define them well, since Claude's routing ability is directly proportional to how well-defined the categories are.